**Can I skip `MaxTokens` in the Anthropic Go SDK? My teammate says the client either picks a default or errors before sending.**

Your teammate is wrong on both counts. The Anthropic Go SDK performs no check that required body or query fields were set, and an unset `MaxTokens` goes to the Claude API as `0`. You may not get an error from the server either: the API can accept `0` and return no output, which makes the omission easy to miss. Give the field an explicit value in every `MessageNewParams`:

```go
message, err := client.Messages.New(context.TODO(), anthropic.MessageNewParams{
	Model:     anthropic.ModelClaudeOpus5_6,
	MaxTokens: 1024,
	Messages:  messages,
})
```

In this call, `messages` is your `[]anthropic.MessageParam` conversation.